A logistics startup is setting up its route-explanation bot on Claude Platform on AWS. Seeing "AWS" in the name, the developer copies `global.anthropic.claude-opus-5-6` from an old Amazon Bedrock project and notes Bedrock's retirement calendar in the runbook.

Both steps need correcting. Claude Platform on AWS uses the Claude API model IDs and not Bedrock-style IDs. For Claude Opus 5.6 the right value is:

```
claude-opus-5-6
```

Where the Claude API has an alias, a convenience pointer that resolves to a dated ID on models before the 4.6 generation, Claude Platform on AWS uses the dateless form.

The lifecycle differs from Bedrock's too. Amazon Bedrock sets its own dates, while Claude Platform on AWS follows Anthropic's first-party model lifecycle. The runbook should record that Claude Opus 5.6 retires not sooner than December 21, 2027.